**The Facebook Ads by Markifact plugin has a "Verified" label in the Claude marketplace. I'm guessing that means Anthropic has confirmed who the developer is?**

Your guess is correct. Verified is the developer tier shown on the Facebook Ads by Markifact listing, and the Claude marketplace explains it this way: "Verified plugins come from developers whose identity Anthropic has verified." For this plugin the developer is Markifact, so the label tells you that Anthropic has verified Markifact's identity. The wording of the tier is about who made the plugin, and the listing offers a "Learn more" link beside it for anyone who wants further detail.